**A progress report is not a finished result**

An architecture studio's assistant starts energy simulations that report back in stages, and its developer marks a simulation done once any result shows up. That rule gives wrong answers when long conversations get summarized.

With async tools on the Claude API, a single tool call can return several `tool_result` blocks over time. Threshold compaction (beta header `compact-2026-01-12`, edit `compact_20260112`) summarizes older context into a `compaction` block once input tokens reach a trigger, and a simulation may be midway at that point.

The test has three parts: gather the call's `tool_result` blocks, consider only those positioned before the `compaction` block, and read the newest. If it has `status: "running"`, the call was still running at the block. In that case the assistant passes the block back as usual and keeps all the original messages before it.